**Swapping tools or renaming a session that already exists**

Midway through a task, an operator might want to give a Claude Managed Agents session a clearer name, different tools, or other MCP servers. All of that is possible by overriding `title`, `agent.tools` or `agent.mcp_servers`, where the two `agent` fields are local to the session; `metadata` can be overridden as well. A spend cap is more limited, since `budget` allows nothing beyond a change or a removal. Setting credential references this way fails, as `vault_ids` is accepted at creation only and rejected afterward. The operation governing these cases is Update.